When deciding how big an eval for a Claude API application should be, settle how many cases to write and how many times to run each one as a single budget, because the two control the same uncertainty. If the uncertainty proves too large, rerunning existing cases more times is the least costly fix, and it stretches further in a paired design; writing more cases is second. The repeat runs are called reps, and the uncertainty they reduce is the eval's noise floor.